A freelance developer named Tobias has cloned Anthropic's `anthropics/knowledge-work-plugins` repository and wants Claude's help with a client's Zoom project. He needs to know how the Zoom plugin gets installed and which files describe it.

The Zoom plugin lives in `partner-built/zoom-plugin`, and its README says to install that directory as a local Claude plugin. Two files inside it are worth opening. The plugin manifest is at `.claude-plugin/plugin.json`. The bundled Zoom MCP connectors are defined in `.mcp.json`.

```text
Zoom Plugin/
├── .claude-plugin/plugin.json
├── .mcp.json
```

When Tobias wants to check the manifest, he reads `.claude-plugin/plugin.json`. When he wants to see which Zoom MCP servers come with the plugin, he reads `.mcp.json`.